**Q: Can mods change what Claude Code looks like on screen, or only what happens behind the scenes?**

They can change the display too. A Claude Code mod, a small TypeScript function that hooks into Claude Code's events, can edit or replace part of the interface that Claude Code draws. A tool result and a question from Claude are two examples of such parts. Mods can also add buttons and inputs, and other mods can respond when you press them, so one mod can react to a control that another mod created. At launch on October 1, 2026, a mod could target the terminal, the desktop app, or both.